The ID, byte size, and SHA-256 hash of the latest zero data retention (ZDR) eligibility list version all come back from one Claude API request (beta `platform-efs-attestation-2026-11-05`):

```json
{
  "data": [
    {
      "type": "eligibility_list",
      "id": "elst_011CZkZEw1jJdr7oATSiWoB2",
      "policy": "efs_edc_20261119",
      "file": {
        "size_bytes": 8012345,
        "sha256": "9f86d081884c7d659a2feaa0c55ad015a3bf4f1b2b0b822cd15d6c15b0f00a08"
      },
      "created_at": "2026-12-01T17:00:00Z"
    }
  ],
  "next_page": null
}
```

In Anthropic's Python SDK, those three values are `version.id`, `version.file.size_bytes`, and `version.file.sha256` for each `version` in `page.data`. The call that produces `page` is `client.beta.user_profiles.eligibility_lists.list(policy="efs_edc_20261119", limit=1)`.